`include_inherited=true` is an optional query parameter for the Claude Rate Limits API endpoint `/v1/organizations/workspaces/{workspace_id}/rate_limits`. Without it, the response holds only the overrides configured on the workspace. With it, the values passed down from the organization show up as well. The parameter defaults to `false`, and a non-boolean value produces a 400 error. The Python SDK takes it as a keyword argument:

```python
import anthropic

client = anthropic.Anthropic()

rate_limits = client.organization.workspaces.rate_limits.list(
    "wrkspc_01JwQvzr7rXLA5AGx3HKfFUJ",
    include_inherited=True,
)
```